**Managing many Claude API keys in a growing organization**

Handling credentials securely gets harder as an organization expands and accumulates more Claude API keys and other secrets. At that stage it helps to have a single encrypted store, precise control over which people may see or use each key, a record of every access and change, and a simple way to rotate keys regularly. Integration with cloud platforms and development tools is often available too, depending on the solution. The kind of tool that offers these capabilities is a Key Management System, or KMS.